Nothing in the results of a hiking-route describer shows how many times each Claude API request was sent. The retry logic sits in a helper function that quietly returns the last response, so a case that took four tries looks identical to one that took a single try, only slower.

An eval harness should record the attempt count per row. That number does two jobs. It lets retries be excluded from latency, so a variant that happened to hit more transient errors, such as 429 or 529, does not look slower. It also makes "attempts run vs attempts scored" visible in the data, where otherwise the gap would appear only on the bill.

The developer keeps the retries, with jittered backoff and a capped number of attempts, and has the helper report its count alongside each response.